**Matching a task to a tool in the BWG Global Research plugin**

Investors who add the BWG Global Research plugin to Claude from the Claude Marketplace on claude.com get a set of tools, which are named operations Claude can use. The plugin, listed under the tagline "Primary Research & Data. Actionable Intelligence.", covers three activities according to BWG: searching its research Library, viewing its upcoming research schedule and getting added to upcoming forums. The tools sort into groups that line up with these activities.

| Goal | Tool group | Tool names |
|---|---|---|
| Find and retrieve research | Search and retrieval | `bwg_search_documents`, `bwg_search_shared_custom_library`, `fetch`, `fetch_shared_custom_library` |
| See what research is coming | Schedule | `bwg_forward_schedule`, `bwg_forward_schedule_changes` |
| Handle event registrations | Events | `bwg_register_event`, `bwg_cancel_event_registration`, `bwg_my_registered_events` |

**If the goal is finding research,** the relevant group has four tools. Two have "search" in their names and two have "fetch". One of each kind refers to a shared custom library: `bwg_search_shared_custom_library` and `fetch_shared_custom_library`.

**If the goal is checking the calendar,** two tools apply. One is named for the forward schedule itself, and the other is named for changes to it.

**If the goal is attending a forum,** the three event tools are the place to look. Their names refer to registering for an event, cancelling a registration and a user's own registered events.

BWG states that this access is based on subscription entitlements, that is, on what the user's BWG subscription grants.